The volunteer coordinator at a food bank tends to write team messages that begin with three lines of background, so people stop reading before they learn that the Saturday shift has moved. The partner-built Slack plugin's `draft-announcement` command, part of the anthropics/knowledge-work-plugins repository, gives Claude structural rules that address this habit.

First, the most important information leads; in the command's words, "don't bury the point." Second, the opening line should be clear and descriptive enough to work as a headline. Third, the announcement ends with a clear call to action or next step, if one applies. For the coordinator, that means an opening line stating the shift change, supporting details after it, and a closing request to confirm availability. An update that asks nothing of its readers can go without that closing step.